**Q: I assumed that pulling raw frames from the Zoom Video SDK on Windows and drawing them myself would be faster than letting the SDK render. Is that so?**

No. The Windows Video SDK skill in the partner-built Zoom plugin says the Raw Data Pipe, where your code receives YUV420 frames and renders them, is slower than the Canvas API, where the SDK draws directly to your window. It lists four disadvantages in total. The approach is CPU intensive, and the YUV conversion can cause frame drops. Manual rendering may show tearing or other artifacts. There is more code to maintain. And performance falls short of the Canvas API. The skill reserves raw data for needs such as filters, custom recording formats, computer vision, custom compositing or non-standard streaming outputs.